**Q: Pilot went fine, security review cleared. What's left to get unified Claude to everyone?**

One permission change and one message remain. Unified Claude is the Claude Enterprise experience in which chat and Cowork are combined, and access to it is controlled by **Chat and Cowork unified**. During the pilot, people outside the test group sat in roles without it. Now that the security review has cleared, give **Chat and Cowork unified** to the remaining roles. Send the announcement a few days before you make that change, with the start date and where to ask questions. Employees have nothing to install, and anyone who doesn't see the new experience on the start date should refresh the Claude app.